**The system prompt that comes with thinking on the Claude API**

*Beginner question. I assumed Claude receives exactly what I send and nothing more. Is that still so once I enable thinking, or do I have to write instructions to make it work?*

There's one addition you don't write. While thinking is active, the Claude API adds a system prompt that supports thinking, the feature that lets Claude reason through a problem before answering. The API supplies this prompt itself, so it isn't part of the text you author.

The condition is that thinking is active for the request. Keep it in mind when you account for usage or compare a request with thinking to one without: the request with thinking includes this API-added system prompt alongside your own content.